Retrying refused requests from a Claude Message Batch, by collecting results with the stop reason `refusal` and resubmitting them to another model, is marked stable by Anthropic on each of these platforms:

- Claude API
- Amazon Bedrock
- Amazon Bedrock (bedrock-runtime)
- Claude Platform on AWS
- Claude Models on Google Cloud (Anthropic managed)
- Claude Models on Google Cloud (Google managed)
- Microsoft Foundry

All seven entries carry the same stable status.